When a package's license file and its file headers disagree, when it is unclear which license a team picked for a dual-licensed package, or when weak copyleft obligations such as file-level disclosure and NOTICE requirements exist but the team has not set up for them, the finding sits one step below Critical. Those three conditions define the 🟠 High rating that the `/oss-review` skill assigns during license review in the ip-legal plugin of Anthropic's claude-for-legal repository.